Nobody wants to restructure an eval runner just because a second prompt revision of a Claude app needs measuring. The Claude API skill avoids that rework by building iteration support into its template: filenames that account for the rep number and allow resume, frozen-pairwise-reference handling, a read-only `_state.json`, and a command line made of `--variant`, `--model`, `--reps` and `--timeout-s`. A new `v2` variant is then a single flag passed to `runner-scaffold.mjs`.